**Q: Claude Code's Console login gives me a "recommended" choice and a "legacy" choice. What's the real difference?**

Both routes sign you in to the Claude Console in the browser, and they differ in what Claude Code stores afterwards. The keyless route requires Claude Code v2.1.242 or later.

- **Sign in with your Console account**, labeled `(recommended)`: Claude Code keeps the OAuth token from the sign-in and stores it as an Anthropic profile. No API key is created.
- **Create an API key**, labeled `(legacy)`: Claude Code creates a Console API key for you and stores it with your other credentials.

If your organization turned off sign-ins without an API key, choose **Create an API key** at the `/login` prompt. Before using the keyless route, unset `ANTHROPIC_API_KEY`.